**Q: I'm mapping out how our app handles each Claude API response when we use a JSON schema. What should happen on `stop_reason: "refusal"`? Same as a cut-off reply?**

Treat it differently. The `stop_reason` field says why Claude stopped, and `refusal` means that Claude declined to reply. With structured outputs, the feature that sends a JSON schema in the request's `output_config` parameter, the right response is to have a person handle the request. Retrying with a higher limit is the fix for `max_tokens`, which signals a cut-off reply.

For example, an app that turns tenants' messages into repair tickets would send the tenant's message to the building's manager. Simple code can do this by using the JSON only when `stop_reason` is `end_turn` and routing `refusal` to a person.